**What a mod's event handler has to work with**

An event handler in a Claude Code mod, known as a hook, can call the mods API, read the event that fired, and hand that event to the following handler. Claude Code supplies one argument for each of these. The first argument is the mods API, written `$`. The second is the event itself, written `e`. The third is the next handler, written `next`. In JavaScript the signature reads:

```javascript
on('tool.call', async ($, e, next) => {
  return next(e)
})
```